# Worked example: a Tuesday in the escalations channel with Claude Tag

Claude Academy illustrates escalation triage with a support channel in which Claude Tag (Claude added to the channel as @Claude) has a standing instruction to triage. For each escalation it looks for matching earlier tickets, tags the owning team, and drafts a first response for an agent to send. Four escalations were posted one Tuesday, and Claude answered each in that escalation's thread.

**The P1.** Three related reports had come in, and Claude rated the escalation P1, the urgent level, on that basis. Zoe receives the P1 pages in this channel, so Claude mentioned her.

**The routing.** Claude tagged the account team because its instruction says to tag the team that owns an escalation.

**The duplicate.** Claude flagged a ticket as a likely duplicate. It did not merge anything; the merge was left to a support agent.

**The agent's turn.** An agent who picks up the flagged duplicate should open the ticket Claude matched before merging. The drafted replies are for an agent to send, and the agent should read each draft first.

**A correction.** Suppose someone disagrees with the severity on ESC-4472. A reply in its thread is enough, worded for example like this:

> ESC-4472 is a P2, because the customer cannot onboard a new team. Remember this for the channel.

Claude fixes the severity from that reply, and it would fix an owner the same way. The second sentence matters: Claude keeps a correction for the channel, through channel memory, when it is asked to.